Escalation contacts in a runbook can be filled in automatically from on-call schedules, and the runbook can be linked to related incident types and change requests. In Anthropic's Operations plugin, Claude is told to do both on the condition that an IT service management tool is connected. That connector is written as the placeholder `~~ITSM` in the `/runbook` skill, which creates or updates step-by-step procedures for recurring tasks.